**Q: People step away from our Claude writing assistant for 20 or 30 minutes, then come back. Am I stuck with a cache that's gone by then?**

You have a second option. Claude prompt caching, which reuses a cached prompt prefix to reduce processing time and cost, defaults to a 5-minute lifetime. A 1-hour lifetime is also offered, and it would span the pauses you describe.

The price of the longer duration shows up at write time: a 1-hour cache write costs more than a write with the 5-minute default. Weigh that against your traffic. When requests arrive closer than 5 minutes apart, the default already renews itself on each use at no extra cost. For gaps that are longer than 5 minutes but under an hour, the higher write price buys a cache that is still there.